**Q: We limit local Code sessions in Claude Desktop with `allowedWorkspaceFolders`. Do I have to add Claude Code's `plans` folder to the list for Plan mode to work?**

You don't, from Claude Desktop v6.28899.2 (2026-11-19). That release changed how `allowedWorkspaceFolders`, the setting that lists permitted folders, worked in local Code sessions so that Plan mode functioned. Claude became able to read plans in Claude Code's `plans` folder, and to write plans there while in Plan mode, even though that folder is outside the listed folders. Note the difference between the two permissions: writing to `plans` was tied to Plan mode, while reading carried no such condition. The change was described for local sessions.